**What buttons does the Code Modernization live progress pane have?**

The pane is an early-access feature of the Code Modernization plugin for Claude Code, in the GitHub repository anthropics/claude-plugins-official. It has six kinds of buttons:

- **put in prompt** places the step listed under **Next** in the prompt box.
- **sign the brief** appears while the brief is unsigned and opens the sign-off dialog.
- **review rules** opens the deck for reviewing business rules.
- **stop the run** appears while agents are working and interrupts the turn.
- **hide** closes the pane, and **show pane** brings it back.
- **system 1/2** appears when the workspace holds more than one system and switches the pane to follow the next one.

Three of them (sign, stop and system) are conditional, so they are not always on screen.